`getSharingUserId()` is a helper function in the Windows Meeting SDK share capture example of the partner-built Zoom plugin, found in Anthropic's knowledge-work-plugins repository. It returns the ID of the first user who is sharing, taken with `GetItem(0)`. The result is 0 in three cases: the share controller is missing, the list of sharing users is null, or the list is empty.

```cpp
unsigned int getSharingUserId() {
    if (!g_shareController) return 0;

    IList<unsigned int>* sharingUsers = g_shareController->GetViewableSharingUserList();

    if (!sharingUsers || sharingUsers->GetCount() == 0) {
        std::cout << "No one is sharing" << std::endl;
        return 0;
    }

    unsigned int userId = sharingUsers->GetItem(0);
    std::cout << "User " << userId << " is sharing" << std::endl;
    return userId;
}
```